**`--sandbox` and `--no-sandbox` on `claude remote-control`**

`--sandbox` and `--no-sandbox` were flags of the `claude remote-control` command until Claude Code 2.1.300 removed them on October 14, 2026. Neither flag had any effect. From that version, passing either one makes the command exit with an error:

```bash
claude remote-control --sandbox      # exits with an error
claude remote-control --no-sandbox   # exits with an error
```

The way to sandbox these sessions is to set `sandbox.enabled` in settings.